**Do I have to rescale my embedding vectors myself before using them in a RAG pipeline for Claude?**

Typically not. The rescaling you mean is called normalization: scaling each vector so that its magnitude, or length, equals 1.0. An embedding API typically performs this step automatically, so you don't need to do the math.

Claude Academy's "Building with the Claude API" course shows the effect in its retrieval-augmented generation (RAG) example, which uses an imaginary two-number embedding model. The vector [0.97, 0.34] becomes [0.944, 0.331] after normalization, and [0.30, 0.97] becomes [0.295, 0.955]. Because each has length 1.0, both can be plotted as points on a unit circle.